Marisol runs a community garden and has a scanned plot application with no clickable boxes. She has already turned its pages into PNG images and marked where each answer belongs, and she wants to know what comes next.

The PDF skill in the research-agent demo of Anthropic's `anthropics/claude-agent-sdk-demos` repository covers this case in its FORMS.md. For a PDF without fillable fields, Step 2, marked REQUIRED, has two parts. First comes a file named `fields.json`, which describes each form field and its bounding boxes, the rectangles around a label and around the space for an answer. Next come validation images made from that file, one per page, which draw those rectangles on the page image so their placement can be checked before any text is added to the PDF.